The growth-pulse skill in Anthropic's Small Business plugin pulls data from several connected tools, including Shopify, Stripe, PayPal, Square and QuickBooks, and it warns against double-counting across them. Its example is a Shopify order settled in Stripe, which is one sale even though both tools are involved. To avoid counting it twice, Claude is instructed to pick one revenue source for the report and name it.